**A long-running scheduled deployment suddenly logged `unknown_error` and paused. We changed nothing. Where should I look?**

Look for a retired model. With Claude Managed Agents scheduled deployments (beta), the next scheduled trigger fails when a retired model is used in any of three places: the agent version that the deployment runs, that agent's advisor, or an agent that it lists. The trigger then records a run with `error.type: "unknown_error"` and pauses the deployment, so check all three. The remedy is to change the model in the agent configuration, move the deployment to the agent's latest version, and unpause. Claude Platform on AWS differs: there the deployment stays active and each trigger records a `session_creation_rejected_error` run.